# Two Shapes of Anthropic's Computer Use Tool, Compared

Anthropic's computer use tool, which lets Claude act on a desktop, has been defined in several dated versions. The README of the Anthropic Computer Use Demo divides them into two shapes: the most recent one, `computer_toolset_20260801`, and the earlier versions, whose API types run from `computer_20241022` through `computer_20251124`.

| | `computer_toolset_20260801` | `computer_20241022` through `computer_20251124` |
|---|---|---|
| Structure | A toolset: one nameless entry in `tools[]` that declares one member tool per computer action | A single `computer` tool |
| Choosing an action | The model calls the action as its own tool, so `tool_use.name` is the member name | An `action` parameter |
| Beta header | No `anthropic-beta` header required | Each version keeps its respective beta header |

The central difference is where the action is named. In the earlier versions one tool handles everything and `action` says which operation is wanted. Under the toolset, a call is named for a member such as `left_click` or `screenshot`, its block carries `toolset_name: "computer"`, and its input holds that action's parameters with no `action` discriminator.

The toolset also has rules for replies and ordering. Each `tool_result` that answers a member call carries the same `toolset_name`. When a turn contains several member calls, they run sequentially, and execution stops on the first failure.

These shapes are not freely interchangeable for a given model. A model supports either the toolset or the earlier dated versions it was trained with, and Anthropic's computer use documentation gives the supported versions for each model. In the demo's sidebar, the earlier versions appear as the `computer_use_*` entries.